An assignment limited to IP related to the company's business, or to IP made with company resources, is narrower than one covering everything created during the engagement. Where the work product is expected to range broadly, that narrowness is a gap. A related question is what pre-existing IP the counterparty keeps out of the assignment, and whether the exclusions are specific or left open-ended. Both questions belong to the assignment gap check in `ip-clause-review`, a skill from the `ip-legal` plugin in Anthropic's claude-for-legal repository.